**Web search and web fetch in the Bedrock agent toolset**

Web search and web fetch are not available in Claude Managed Agents on Amazon Bedrock (beta). The agent toolset, meaning the agent's built-in tools, has a `configs` list (`Configs` in C# and Go) whose entries name individual tools. If an entry names web search or web fetch, the request returns a 400 error. The error occurs even when the entry exists only to turn the tool off, so leave both tools out of `configs` entirely.